To find out which endpoints the Zoom AI Companion API offers, a developer using the Zoom plugin for Claude can read an inventory whose HTTP methods and paths were generated from the `paths` object of the official Zoom API Hub. That inventory mirrors Zoom's OpenAPI document for AI Companion and calls itself authoritative. It is the reference file `ai-companion.md`, kept in the plugin's rest-api skill at `partner-built/zoom-plugin/skills/rest-api/references/` in the anthropics/knowledge-work-plugins repository on GitHub.